**When the Platform Zero Data Retention terms are required**

Acceptance of the Platform Zero Data Retention terms must come before Claude Opus 5.6 is used under legacy zero data retention (Legacy ZDR) in a promptable offering. The exception is an organization whose previously signed terms already cover the model. Cloud provider users and organizations with an account team don't need additional terms with Anthropic for internal use or non-promptable offerings, provided the Anthropic account team has confirmed that they're eligible.